**When a chunk lambda is not enough for an async Claude stream**

A one-argument lambda given to `subscribe()` sees the chunks of a streamed Claude API response. Code that must also react to the ending, whether successful or failed, needs a second callback. The Anthropic Java SDK reports the outcome as an `Optional<Throwable>`, empty after a clean finish and holding the error otherwise. To receive it, subscribe with a `new AsyncStreamResponse.Handler<>()` that defines `onNext` for chunks and `onComplete` for the ending.

```java
client.async().messages().createStreaming(params).subscribe(new AsyncStreamResponse.Handler<>() {
    @Override
    public void onNext(RawMessageStreamEvent chunk) {
        IO.println(chunk);
    }

    @Override
    public void onComplete(Optional<Throwable> error) {
        IO.println(error.isPresent() ? "Something went wrong!" : "No more chunks!");
    }
});
```